**Is `read_only` a lock an admin toggles on Claude Tag credentials, or does it get set some other way?**

It's a response field that reflects the credential's state, not one you send when adding a credential. In the Claude Tag API (beta, Claude Enterprise only), a Bundle credential is read-only when its configuration goes beyond what the API supports, which happens in two ways:

* **Type:** `auth.type` isn't `bearer`, `basic`, `gcp_service_account_key` or `oauth2_jwt_bearer`. Examples are `aws_sigv4` and `oauth2_authorization_code`.
* **Setting:** it uses an option that the API lacks, such as a limit on HTTP methods, another port or extra JWT claims.

Separately, a credential is read-only when Claude can't use it because it's awaiting approval or isn't enabled in claude.ai. In each case, API updates and deletes return `400` with `credential_read_only`.